Helen teaches high school history and uses Claude both to ask quick questions and to delegate longer jobs such as assembling a unit's materials. She wants to know whether she must look in two places for her work. The Claude Cowork update of July 7, 2026 brought the two together. On web and desktop, chat and Cowork, the product where a user hands Claude a whole task, share one home, and a user's projects and artifacts live together across both. Anthropic summed up the aim this way: "Delegating is now as easy as asking." Helen can therefore ask a question or hand off a task from the same home and find her projects and artifacts in either. Anthropic described this shared home for web and desktop.